**Restricted pool assignment belongs to an organization owner**

"Restricted pool" is Claude Tag's term for a self-hosted runner pool that only some members may use. The Claude Tag API can't move a Slack channel or workspace onto such a pool, and it can't move one off either. Both moves are made by an organization owner in claude.ai. The API itself is in beta, takes the header `experimental-claude-tag-2026-10-21`, and is open to Claude Enterprise organizations only.